**Q: Our inspector pulled three parts for a first-article recheck and two failed. What number would Claude for Manufacturing's nonconformance skill call suspect?**

It would not simply call it 2. The reference for the `ncr-writeup` skill, which writes nonconformance reports in Anthropic's Claude for Manufacturing plugin, uses this very case. It holds that the quantity of defective parts somebody found is almost never the quantity that is suspect. The question to ask is what else the same cause could have reached. The starting position is stated this way: "if the cause could have affected the whole run, the whole run is suspect until proven otherwise." So if the cause of your two failures could have touched every part in the run, the suspect quantity begins as the full run.